**GovCloud, Converse and beta terms for paused turns**

On Amazon Bedrock, continuing a paused Claude turn isn't possible in AWS GovCloud, and on bedrock-runtime it requires InvokeModel because Converse lacks support. The capability is also offered on Microsoft Foundry, Claude Platform on AWS, the Claude API, and both the Google managed and Anthropic managed forms of Claude Models on Google Cloud, always as a beta. The Beta Services section of the Service Specific Terms and the customer's agreement with Anthropic, such as the Commercial Terms of Service, govern it. The feature is Resumable Messages.